A sales rep tells a law-department attorney at a manufacturer, "Our model supplier promises never to train on inputs." The attorney wants to know whether that promise reaches her company at all. For a stacked vendor, meaning one that deploys or resells another company's model, the vendor-ai-review skill in Anthropic's claude-for-legal repository tells Claude to identify (a) whose terms govern training on inputs, retention and safety, (b) who is contractually liable for model behavior, and (c) whether each upstream commitment, such as "no training on inputs", is flowed down to the customer or remains between the vendor and the upstream provider only. Claude also flags any clause where one party disclaims responsibility for the other, for example "Azure disclaims responsibility for OpenAI model outputs", and checks whether the counter-party's contract closes that gap.